**Q: Can I stop members from making and passing around their own Claude plugins? And is there a kill switch for all of it?**

Both controls are on the **Policy** tab of **Plugins & skills** in **Organization settings** (https://claude.ai/admin-settings/skills?tab=policy), on Claude Team and Enterprise plans. The tab has switches for what members can do themselves:

* Create and add their own plugins and skills
* Share them with each other
* Publish them to the organization

It also holds the switch that turns plugins and skills off for everyone, which is your kill switch. The **Skill and plugin security scanning** switch is there as well; it turns on the security scan whose result appears on the **Inventory** tab.